Lucia, a marketing coordinator whose company uses a Claude Team plan, has taught Claude two routines. One formats event recaps and matters only to her two closest coworkers. The other applies the brand voice and would help the whole company. She had planned to send both around by typing in names one at a time.

Both routines are skills, meaning workflows she created for Claude, and Team and Enterprise plans offer two ways to distribute them. Sharing gives a skill to specific people or groups while the creator keeps control, which suits the event recap skill. Skill sharing works in both chat and Cowork. Publishing hands a skill to the organization's library so that anyone in the organization can install it. To reach the entire company with the brand voice skill, Lucia publishes it instead of sharing it.